**Can I make just one workspace HIPAA-ready and keep the rest of our Claude API usage general-purpose?**

HIPAA readiness on the Claude API is enforced for the whole organization, so it isn't scoped to one workspace. A company that needs both kinds of access should run two organizations: one HIPAA-enabled for work involving protected health information, and another for general-purpose use.

Plan the split before enabling, since the setting is permanent. A HIPAA-enabled organization can also get a `400` error for requests that include ineligible features, such as `code_execution`. Workloads that need those features and don't require HIPAA readiness belong in the other organization.